Imagine three Claude model and effort pairings, each evaluated once, with scores a few points apart. Sorting them by score would be reading noise, since small deltas from single runs are no basis for a ranking; each score only supports a pass or fail call. What can be trusted from those runs is how many thinking tokens were realized, how many output tokens were produced and how many tool rounds occurred per case. Those three measurements are the run's telemetry.